**Q: Do I have to trust whatever my parallel Claude subagents report back, or does the orchestration-mode example check them somehow?**

It checks them adversarially. In this Claude API example, a main loop (the orchestrator) fans subtasks out to parallel subagents. When that first wave finishes, a second wave starts, using the same subagent path, `run_subagent` in Python. Each verifier is given one result and told to try to refute it by re-deriving the claims from the underlying material. Its prompt includes the line "Default to refuted if uncertain."

A refuted result isn't thrown away. The orchestrator receives the original result together with its verdict and weighs the two. Verifiers report through the custom `report_findings` tool, with a summary of the form `refuted: <why>` or `confirmed: <why>`.